`check.py` is the verification script in the "Ship Your First Managed Agent" workshop. It drives the live API and prints PASS or FAIL per part:

```
python check.py --part N
```

The workshop's CLAUDE.md notes that participants will not ask for the check, so Claude Code must run it on its own, fix whatever fails and run it again until it passes. Claude Code then explains its work in three short bullets covering what changed, the Claude Managed Agents concept it uses, and where to see it in the dashboard.